`beta.skills.list(source="anthropic")` in the Anthropic Python SDK returns the Anthropic-managed Skills, the pre-built instruction and code packages such as `xlsx` and `pdf`. As shown in the Claude Cookbook tutorial of October 14, 2025, this beta Claude API call requires the skills beta header, which is set through `default_headers` when the client is created. Every item in the response's `data` carries `id`, `display_title`, `latest_version` and `created_at`.

```python
from anthropic import Anthropic

client = Anthropic(
    api_key=API_KEY, default_headers={"anthropic-beta": "skills-2025-10-02"}
)
skills_response = client.beta.skills.list(source="anthropic")
for skill in skills_response.data:
    print(skill.id, skill.display_title, skill.latest_version, skill.created_at)
```